The Workspace object is what the Claude API's Create Workspace endpoint (`POST /v1/organizations/workspaces`) returns on success, with status 200. Its `type` is always `"workspace"`. The other fields are `id`, `archived_at`, `compartment_id`, `created_at`, `data_residency`, `display_color`, `external_key_id`, `name`, `tags` and `user_profile_id`.

```json
{
  "id": "wrkspc_01AbCdEfGhJkLmNpQrStUvWx",
  "archived_at": "2024-11-01T23:59:27.427722Z",
  "compartment_id": "f8a7b6c5-4d3e-4f1a-8b9c-0d1e2f3a4b5c",
  "created_at": "2024-10-30T23:58:27.427722Z",
  "data_residency": {
    "allowed_inference_geos": "unrestricted",
    "default_inference_geo": "global",
    "workspace_geo": "us"
  },
  "display_color": "#6C5BB9",
  "external_key_id": "ekey_01SDCCSbTxrXDpWc1phhtcfK",
  "name": "Workspace Name",
  "tags": {
    "env": "prod",
    "team": "platform"
  },
  "type": "workspace",
  "user_profile_id": "uprof_01SDCCSbTxrXDpWc1phhtcfK"
}
```